Rosa runs events for a trade association. Her days mix two-minute questions, such as how to phrase a reminder to speakers, with large jobs like a post-event report due at noon. She used to ask the small questions in one part of the Claude app and start the big jobs in another.

On September 16, 2026, Anthropic announced that Claude Cowork and chat were merging into one Claude. Cowork had been built as a separate place for bigger work. With the merger, Rosa brings the quick question and hands over the report in the same place, and Claude takes it from there. According to Anthropic, Claude keeps working even after the user has closed their laptop, so she can hand off the report, shut the lid and head out to the venue.